**How much of the output was reasoning?**

A product manager for a tutoring app wants to know what share of generated tokens went to the model working things out and what share went to the answer. The app uses the TypeScript Agent SDK.

`Usage`, the token statistics type, has an `output_tokens_details` field that breaks billed output down by category. It currently carries one field, `thinking_tokens`, which counts output tokens generated as internal reasoning, including the thinking-block delimiters. Subtracting it approximates the non-reasoning output:

```typescript
function approxAnswerTokens(u: Usage): number {
  return u.output_tokens - (u.output_tokens_details?.thinking_tokens ?? 0);
}
```

The breakdown is meant for observability, not billing, and `output_tokens` stays the authoritative total. It should be read from the result message's `usage`. The field requires TypeScript SDK v0.3.228 or later, which bundles Claude Code v2.1.228.